# Maintainer notes: a shared Python helper that handles other teams' sessions

Our helper library receives Claude Managed Agents sessions (beta, header `managed-agents-2026-04-01`) that other teams create. Some have async tools on, which means that the agent keeps working while its tool calls run. Contributors should keep four properties intact.

**Select the mode from the session response.** The helper didn't create the session, so it reads `async_tools` to choose how to answer calls. It must not fail on a `type` or a field that it doesn't recognize:

```python
def async_tools_type(session):
    setting = getattr(session, "async_tools", None)
    return getattr(setting, "type", None)

uses_async = async_tools_type(session) == "enabled"
```

Avoid strict validation that raises on extra fields or unknown values. Ports to Java and PHP read `asyncTools`, and ports to C# and Go read `AsyncTools` and `Type`.

**Report failures from every signal.** A refusal or a failed turn isn't read from `stop_reason` alone when async tools are on. The helper also reads `stop_details` on idle events and watches for `session.error` events. Java and PHP use `stopReason` and `stopDetails`, and C# and Go use `StopReason` and `StopDetails`.

**Make no promise about agent text.** Callers have asked for a function that returns everything the agent said by collecting `agent.message` events. A client shouldn't depend on that event for all of the agent's text in these sessions, so we don't offer that guarantee.

**Don't label results as ours by event type.** The name `user.custom_tool_result` suggests the client, but the server writes this event when it closes a call, and a script can send it too. The helper's callbacks therefore say "result observed", not "result delivered".